**Q: I came across something called Deal Desk in Anthropic's cwc-workshops repo. Is it a supported product I can use for real acquisition research?**

No. Deal Desk is workshop sample code, kept under `production-ready-agent` in the GitHub repository anthropics/cwc-workshops. It is a chat-first UI over a multi-agent M&A (mergers and acquisitions) research team, built on the Claude Managed Agents API. A coordinator agent delegates to four research sub-agents in parallel and emits a graded investment thesis, while the UI streams every event. The project is not maintained and does not accept contributions. Every company and every financial figure in Deal Desk is fictitious, so its data describes no real acquisition target.